A repository without its own monthly Claude Code Review spend limit falls back to the organization's default, provided one is set; the Compliance API reports that default as `repo_monthly_limit_usd_cents` on `claude_code_review_config_updated`. Per-repository limits, in US cents, appear on a different activity from `GET /v1/compliance/activities`, `claude_code_review_repository_updated`. There the earlier limit is `previous_monthly_limit_usd_cents`, left out if none existed, and the limit after the change is `monthly_limit_usd_cents`, left out when the repository has no limit of its own.